The spec for a radio station's show-prep tool has two lines about timing. One asks for host notes at 6:45 AM Los Angeles time every day. The other asks for an agent to rewrite the headline ticker every 20 seconds.

Scheduled deployments in Claude Managed Agents (beta) can handle the first line. Timing is defined by two values inside `schedule`: a cron `expression` and a `timezone`. In Python:

```python
schedule={
    "type": "cron",
    "expression": "45 6 * * *",
    "timezone": "America/Los_Angeles",
},
```

The expression is standard POSIX cron, ordered minute, hour, day-of-month, month, day-of-week, and the timezone is an IANA identifier. In the C# and Go SDKs the names are capitalized: `Schedule`, `Expression` and `Timezone`.

The ticker request does not fit. The minute is the finest granularity a schedule supports, so a 20-second cadence cannot be expressed.